**Q: I've always understood that resending the full chat history is the only way to hold a conversation over the Claude API. Is there really no alternative?**

There is one: message threads, a beta feature. They're an option for apps built on the Claude API that don't want to send the whole conversation every time someone writes a new message.

The resending pattern you know exists because the Claude API doesn't remember earlier messages. In that pattern, your app keeps one list of messages for each conversation, saves every message in it, sends Claude the entire list with each new message, and leaves earlier entries unchanged. If you'd prefer to avoid that repeated sending, try message threads, keeping in mind that the feature is in beta.